**Could stolen keys undo the pause?**

A freight-brokerage firm paused its rate-quoting agent, stopped the compromised sandbox, and force-stopped the work item (the session's entry in the environment's queue). Someone suggests closing the incident, since the bad code is gone.

One step remains on self-hosted Claude Managed Agents: revoke and replace each credential that the sandbox could read. List what was within reach. One example is the environment key of a worker that polls for work. The server API key deserves particular attention, because code that has it can unpause agents, including the one the firm just paused.

The test is whether the sandbox could read a credential. Be aware also that event streams opened by a leaked key or worker token can stay open until you restart the servers, and that a restart erases a server that has no database.